**Briefing: status of Anthropic's Prompt Engineering Interactive Tutorial**

Anthropic no longer maintains its Prompt Engineering Interactive Tutorial, which lives in the GitHub repository anthropics/prompt-eng-interactive-tutorial. A notice at the top of the README gives the reason: "This tutorial was written for models that have been retired, and this repository will be archived on or after December 21, 2026." That date marks the earliest point of archiving, and the notice allows for a later one.

**What the course set out to do.** The tutorial introduced itself as a course meant to give learners a comprehensive, step-by-step understanding of how to engineer optimal prompts within Claude.

**Which models it assumed.** The lessons were built around Claude 3 Haiku. When the README was written, it called Haiku Anthropic's "smallest, fastest, and cheapest model" and listed two other models, Claude 3 Sonnet and Claude 3 Opus, as more intelligent than Haiku, with Opus the most intelligent of them. These descriptions date from the tutorial's writing, and the maintenance notice now says that the models the course was written for have been retired.

**A second format.** Besides the repository, the tutorial has a Google Sheets version that relies on Anthropic's Claude for Sheets extension. The README recommended that version on the grounds that it is more user friendly.

**Where the README sends readers instead.** The notice names two destinations: "Prompting best practices" and Claude Academy, at academy.claude.com.